**Q: I keep hearing "prompt engineering." Is it just the skill of writing a clever prompt on the first try?**

No, the work mostly happens after the first draft. Claude Academy's "Claude with Amazon Bedrock" course describes prompt engineering as taking a prompt you have already written and improving it so that it produces more reliable, higher-quality outputs.

The process has three parts. You write an initial prompt. You evaluate how well that prompt performs. Then you systematically apply engineering techniques to improve it step by step. The first version serves as a starting point that you can measure, and each later change is a deliberate technique applied to that version rather than a fresh guess.